**Q: Suppose something fails halfway through matching a transaction to an invoice with the TRES Finance plugin in Claude Code. What is Claude supposed to do?**

The `tres-invoice-bill-matching` skill tells Claude that if any mutation errors, it should show the error message verbatim and offer to retry. The skill can run three TRES mutations: `matchApAr` for the match, `setManualFiatValue` for fiat alignment (setting the transaction's fiat value to the invoice or bill amount), and `syncSpecificTransactions` for the sync to the connected ERP. Which one fails matters. `matchApAr` runs first and is the mutation that actually links the ledger transaction to the invoice or bill, so if it fails, the fiat alignment and the ERP sync are moot.